**In-app Google sign-in**

In-app Google sign-in is an authentication method for connecting Claude Desktop on 3P (third-party inference) to Claude Models on Google Cloud (Anthropic managed), and it needs Claude Desktop 19.28495.1 or later. Users click **Sign in with Google Cloud** in the app and complete the sign-in in their browser. The flow relies on an OAuth client that the administrator creates in the Google Cloud project. Claude Desktop stores each user's Google token on that user's device.